Ingrid runs a homeware business whose orders come in through an online shop, whose stock and invoices sit in a planning system, and whose customer notes live in a sales tool. She wants to ask Claude about all three without copying numbers between windows.

Millentic addresses the first half of that problem. It connects a company's business systems, such as webshops, ERPs (enterprise resource planning systems) and CRMs (customer relationship management systems), to a data warehouse that belongs to the company. The Millentic connector, listed in the Claude marketplace, handles the second half by bringing that warehouse data into Claude.

The data therefore travels in two steps: Ingrid's systems feed her own warehouse through Millentic, and the connector makes what is in the warehouse available in her conversation with Claude.